`sandbox.failIfUnavailable` set to `true` ties Claude Code's exit to one startup check, which covers platform support and dependencies for the Bash sandbox. A sandbox can pass that check and still fail to initialize afterward. In that case Claude Code doesn't exit with an error. The session runs, and Claude Code refuses each sandboxed command.

```json
{
  "sandbox": {
    "enabled": true,
    "failIfUnavailable": true
  }
}
```